Customer-managed encryption keys (CMEK) limit the Bundle changes that an organization can make with the Claude Tag API, which is in beta for Claude Enterprise organizations. Adding a repository or plugin is refused, as is adding or updating a credential or domain entry. The Anthropic account team can explain which changes remain possible. A `400` response that gives the organization's use of CMEK as the reason carries the code `cmek_operation_unsupported`.